**Listing batches on the Claude API only gives me 20. How do I get more per call?**

Set the `limit` query parameter. On the List Message Batches endpoint (`GET /v1/messages/batches`), `limit` is an optional number that sets how many items come back per page. It defaults to `20`, which explains the count you saw, and it accepts values from `1` to `1000`.

```bash
curl "https://api.anthropic.com/v1/messages/batches?limit=1000" \
    -H 'anthropic-version: 2026-10-21' \
    -H "Authorization: Bearer $ANTHROPIC_API_KEY"
```

Since `1000` is the largest page size, a Workspace with more batches than that takes several calls. Pass the response's `last_id` as `after_id` to fetch the following page.